Suppose a member of a Claude Enterprise organization is not an Owner but has to publish the company's desktop extensions (local MCP servers for Claude Desktop) to colleagues. A custom role with **Libraries** set to **Can manage** gives that member the right to upload them. That custom-role route applies to Enterprise plans; on a Team plan the task belongs to an Owner. Either way, the control being used is the desktop extension Upload.